The metrics-review skill in Anthropic's product-management plugin counts "One dashboard for all audiences" among its dashboard anti-patterns, the design habits it advises against. The reason it gives is that executives, PMs (product managers) and engineers need different views. In the skill's own words, "One size does not fit all."